The binder-gauntlet back-tests from Anthropic did not run four dedicated aggregation and solubility predictors: Aggrescan3D, NetSolP, CamSol and TANGO. These tools carry terms that a customer must check before sending proprietary sequences; CamSol is a web server whose terms exclude such sequences, and TANGO carries an academic licence. The sequence-window heuristic stands in until the predictors are listed in the user's `TOOLS.md`, the file that tells Claude how to call each tool. T-cell epitope load, which would use NetMHCIIpan (academic licence), was also not computed.